**Keeping the reason next to the decision**

The maker of a tide-and-wind app for sailors decides to live with a known gap in one security control for now. Her habit is to post the reasoning in a team chat, where it gets buried within a week.

On the Security posture page in claude.ai, she can attest to the control, meaning she records how the organization stands on it, and choose the value Accepted risk. The page can ask a question at that moment. If it does, the answer she writes is saved with the attestation and is called its comment. Anthropic stores the comment as one part of the attestation, with the fields (control, value, dates, account) as the other. The question is not guaranteed: in an organization that cannot save comments, the page displays no comment box and asks for no answer.